**`response.content[0]` is just text from Claude, not the file command I wanted. Am I reading the response wrong? (Python SDK)**

A Messages API response can hold several content blocks. In Anthropic's text editor tool example, `claude-opus-5-6` puts a text block ahead of its tool call. Loop over `response.content`, pick out blocks whose `type` is `"tool_use"`, run each through your handler, and build a `tool_result` that carries the block's `id`:

```python
def handle_editor_tool(tool_call):
    command = tool_call.input.get("command", "")
    # Run view, str_replace, create or insert, and return the outcome


for content in response.content:
    if content.type == "tool_use":
        result = handle_editor_tool(content)

        tool_result = {
            "type": "tool_result",
            "tool_use_id": content.id,
            "content": result,
        }
```

That `tool_result` goes back to Claude inside a user message in your next request.